**The Sentry CLI plugin in the Claude marketplace**

Sentry CLI is a plugin listed in the Claude plugin marketplace on claude.com. Its listing sums up the purpose in one line: "Skills for using the Sentry CLI to interact with Sentry from the command line." CLI is the usual abbreviation for command-line interface.

*Contents.* The listing's heading "What's included" shows a single component, labeled as a skill and named `sentry-cli`. That skill is a guide, and its subject matches the plugin's stated purpose: working with Sentry from the command line by means of the Sentry CLI. Although the summary line speaks of "skills" in the plural, the count of included skills is one.

*When the skill applies.* The description of `sentry-cli` names the user questions that it is meant for. They fall into three groups:

1. Viewing things in Sentry, namely issues, events, projects and organizations.
2. Making API calls.
3. Authenticating with Sentry.

A user who asks how to see the issues or events in Sentry is asking about the first group. A user who asks how to authenticate before doing anything else is asking about the third. In each case the skill's description says that `sentry-cli` is to be used.